**Ending webhook delivery of MCP events**

A client has two ways to end webhook event delivery from an MCP server. The slower one is to quit refreshing the subscription and wait until its time to live (TTL) runs out. A subscription granted with no expiry never lapses like this, so it needs an explicit unsubscribe. For that case, and whenever termination must be immediate, the client calls `events/unsubscribe`. Both routes are the webhook kill switch of SEP-3415 (created 2026-10-05), the Model Context Protocol Events extension.